**A field-by-field look at the Messages API tool loop**

The Messages API tool loop, the exchange between an application and Claude when a tool gets called, is taken apart in one of Anthropic's thinking examples. That example selects a single tool call and follows the traffic behind it, which consists of two requests and their responses. It goes through them one field at a time, under the title "Reading the requests of a Messages API tool loop."